**"Also update the tests," typed while the agent is busy**

An agent on the Claude Messages API is midway through a refactor when the user sends an extra request. The aim is for the model to absorb it into the ongoing job and not abandon that job for a new one. With Claude Sonnet 5.5 or Claude Haiku 5.5, put the words in a `text` block that follows the final `tool_result` within the same `user` message. With other supported models, such as Claude Fable 5.2, relay them after the next tool result as a mid-conversation system message (`role: "system"`).